Unused products show up as zeros in Claude Enterprise analytics records, not as a `null` object. A parser can therefore expect the Cowork or Office Agent object on each user-activity record, yet it should still handle `null` in individual fields, where `null` stands for an unavailable value. These per-product metric objects of the Claude Enterprise Analytics API have one exception to being always present. Fields for Chat and Cowork unified (claude.ai chat with Cowork's features) are dropped from responses on deployments that do not offer it.